**Q: How far ahead does Pursuit claim to spot government deals?**

Pursuit gives a window of 6-18 months before a government solicitation exists. A solicitation is a formal request to vendors, such as an RFP (request for proposals). In its plugin listing in the Claude marketplace, Pursuit says it helps sellers generate more pipeline by surfacing "verifiable buying intent" during that window. Its stated reason for working this early is that a posted RFP is usually already wired for a vendor who has been in the room for months. The 6-18 month range is Pursuit's own figure.